**Tool-agnostic plugins and `.mcp.json`**

The plugins in Anthropic's knowledge-work-plugins repository, the HR plugin among them, are described as tool-agnostic. Their workflows are written in terms of categories such as HRIS (human resources information system), ATS (applicant tracking system) and email, rather than specific products. The file `.mcp.json` pre-configures specific MCP (Model Context Protocol) servers, but those are not the only choices: any MCP server in the same category works.